# Ask a platform engineer: running the Anthropic Terraform provider for the long term

*Our first apply worked. We manage workspaces, service accounts and a few Managed Agents resources. What should we settle now, before the repository grows?*

Three decisions are worth making early.

**Know what your state describes.** State is the plain-text record that Terraform keeps of your configuration. For organization resources it stores no secrets, which can make it seem uninteresting. It does, however, amount to a map of access: the arrangement of your workspaces and service accounts, plus your federation issuers and rules. Add the `anthropic_organization_user` or `anthropic_organization_users` data source, and members' names, emails and roles join the record. Anyone who reads it can tell which people and service accounts can act in the organization.

**Choose the credential type per service.** An `anthropic_beta_vault_credential` holds the secret for an agent's MCP server. When the service behind that server supports OAuth, favor an `mcp_oauth` credential that has a refresh token, and pass over the long-lived static token.

**Control when the provider changes.** The provider is still in beta, and a later release can alter resource types or their arguments so that your configuration needs edits. Commit the Terraform lock file alongside your configuration. A new release then comes in when you decide to take it, and you can schedule the edits for the same change.